Before launching a research assistant built on the Claude Agent SDK, Daniel worries about a gap. His main agent hands parts of each job to helper agents, and he is unsure whether his check on shell commands still applies once a helper takes over. He has begun sketching a second set of checks for the helpers.

That second set is unnecessary, because both kinds of hook in the SDK fire inside subagents, the agents that handle isolated subtasks in a fresh context. Filesystem hooks, defined in `settings.json` and loaded through `settingSources`, fire in the main agent and in any subagents it spawns. Programmatic hooks, the callbacks passed to `query()` through the `hooks` parameter, also fire inside subagents. The two kinds run side by side, so Daniel can keep his check in either form and it fires for delegated work as well.